**My logs show three outbound calls to the Claude API for one failed `create`. Is something in my Java code looping?**

Probably not. The Anthropic Java SDK has retry logic built in, and out of the box it repeats a failed request up to two more times. The original call plus those two retries gives the three attempts you're seeing. This applies only to certain kinds of failure: connection errors and timeouts, the statuses 408, 409 and 429, and 5xx server errors. Two retries is just the default, so if you'd like a different number, set it with `maxRetries` when you build the client.